The Claude Cookbook tutorial "Claude RAG agents with LangChain v1", published March 14, 2024, ran on Python 3.10.12 and installed nine prerequisite packages, each pinned to an exact version. They cover LangChain and its companion packages, the Anthropic Python SDK (`anthropic`), the Voyage AI and Pinecone clients, and Hugging Face's `datasets` library:

```
%pip install -qU \
langchain==0.1.11 \
langchain-core==0.1.30 \
langchain-community==0.0.27 \
langchain-anthropic==0.1.4 \
langchainhub==0.1.15 \
anthropic==0.19.1 \
voyageai==0.2.1 \
pinecone-client==3.1.0 \
datasets==2.16.1
```